**Q: I understand that vague agent prompts are bad, but I'd like to see what a fixed one looks like. Does plugin-dev show a worked example?**

It does. Plugin-dev's system prompt design guide (`system-prompt-design.md`) corrects its three pitfalls (vague responsibilities, missing process steps, undefined output) with an illustrative TypeScript type-safety agent.

The responsibilities become specific: analyze TypeScript code for type safety issues, identify missing type annotations and improper 'any' usage, and recommend specific type improvements with examples. The process becomes numbered:

```markdown
**Analysis Process:**
1. Read code files using Read tool
2. Scan for type annotations on all functions
3. Check for 'any' type usage
4. Verify generic type parameters
5. List findings with file:line references
```

The output becomes a "Type Safety Report" with Summary, Issues Found and Recommendations sections, where a sample issue is a missing return type on `processData` at `file.ts:42`.